**Decision guide: does your Claude API workload suit prompt caching?**

Prompt caching lets a Claude API application store context within a prompt and reuse it on later requests. Four questions indicate whether it fits.

**Are you leaving useful context out because it is long?** Detailed instructions and example responses help improve every response Claude generates. Storing and reusing them makes it more practical to keep them in the prompt, so an application that has trimmed its instructions for size is a candidate.

**Does the same detailed content come up repeatedly?** Repetitive tasks over a large body of text, such as many questions about one book, are where significant savings arise. The Claude Cookbook prompt caching tutorial, published August 14, 2024, put the gains from fully leveraging the feature at a latency reduction of more than 2x and a cost reduction of up to 90%. The cost figure is an upper bound. A document that is sent only once never reaches the later call that would read from the cache.

**Is the application a one-off question or a conversation?** Either shape qualifies. Caching can be applied in a single turn, for instance a document followed by one question, and across a multi-turn conversation in which the user and Claude exchange several messages.

**Where does the time go?** Prompt caching speeds up input processing only. An application with a very large prompt and short replies has the most input time to recover. If most of the wait is Claude writing a long response, caching leaves that part unchanged.